**Q: I read `platform_workspace_inference_data_retention_disabled` as "data retention got turned off for this workspace." Correct? And what else gets logged for workspaces?**

The thing being disabled is the override, not retention itself: this type records that the workspace's zero data retention override was disabled. Its counterpart, `platform_workspace_inference_data_retention_enabled`, records the override being enabled.

The Claude Compliance API's feed (`GET /v1/compliance/activities`) records other workspace events too, including:

- `platform_workspace_created`: a workspace was created.
- `platform_workspace_archived`: a workspace was archived.
- `platform_workspace_anthropic_human_review_updated`: the workspace's Anthropic human review setting was enabled or disabled. One type covers both directions.

```http
GET /v1/compliance/activities?activity_types[]=platform_workspace_inference_data_retention_disabled
```